Wei connects a ticketing system to Claude through an MCP server, and the request is refused with HTTP 400. She checks the network and her credentials and finds nothing wrong, then reads `error.details.error_code` in the response body: `mcp_server_name_invalid`.

In the beta Claude Messages API, this code means the model does not accept the name of an MCP server that the request names. The name can appear in two places: the `mcp_servers` parameter and any `mcp_tool_use` block in the request.

The fix is to rename the server everywhere the request names it and then retry. Wei's request carries earlier turns of the conversation, so changing `mcp_servers` alone is not enough. She also updates the name in each `mcp_tool_use` block that her request sends.